Trying to save time, an ERP administrator drops a NetSuite token into the conversation "so you can check the connection" and waits to hear whether it worked.

The skills in the Claude for Manufacturing plugin never accept credentials from chat. Their shared instructions in `secret-config.md` call for a reply that tells him three things. The credential has touched the transcript, so it must be rotated. Connector authentication happens in Claude's connector settings or in the environment, never in chat. And nothing was done with what he pasted. Throughout, the string is called "the token you pasted" and is not repeated.

He cannot ask for it to be saved with the plant's other values either. The profile route, which stores figures like labor and burden rates on the plant's private rates page, is for commercial rates only.